**Q: If my prompt asks Claude Fable 5.1 to read three files, do I have to tell it to fetch them all at once?**

Usually you don't. Claude Fable 5.1 generally makes parallel tool calls, meaning several tool requests in a single response, when the request names several things to fetch. A message such as "Summarize pyproject.toml and README.md." lists its targets outright, which is the case where parallel calls are the expected behavior.

The exception is coding and computer-use loops in which the next independent calls are only implied by the task. There Claude Fable 5.1 might make one call per turn, and a short batching instruction at the end of the current request addresses it.